Too much material for one context window calls for dividing the job and giving every part its own Claude session or its own subagent. Which of the two is cheaper? On Anthropic's internal defect-search benchmark, running a separate Claude Opus 5.5 session at default effort for each part scored about the same as an alternative that cost about a third less. That alternative was an orchestrator setup: Claude Opus 5.5 delegating to Claude Sonnet 5.5 subagents.